A platform engineer pushes her company's gateway key to managed laptops. A teammate asks where the desktop app picks up that key and how it keeps it while running.

For Claude Desktop on third-party (3P), the handling of a credential depends on how it is delivered. Credentials delivered through managed configuration, such as `inferenceGatewayApiKey` or `inferenceBedrockBearerToken`, are read from the OS preference store or the registry when the app launches, and the app holds them in memory. Her gateway key, set as `inferenceGatewayApiKey`, follows this path. A key that a user saves in the in-app configuration window is handled differently: it is stored in the `configLibrary/` files. To trace her pushed key, the engineer looks at the preference store or registry on the device.